**Q: New to this. When my Claude Code channel sends an event, what does Claude actually see? And where would I put something like who sent the message?**

Claude receives each event from a channel (an MCP server that pushes events into a Claude Code session, a research preview feature) as a `<channel>` tag. The two params of the `notifications/claude/channel` notification map onto that tag. The `content` string becomes the text inside the tag, and every entry in `meta` becomes an attribute on the tag.

Sender name belongs in `meta`, along with other routing context such as a chat ID or an alert severity. Sending `meta: { severity: 'high', run_id: '1234' }` with a build failure as `content` produces:

```text
<channel source="your-channel" severity="high" run_id="1234">
build failed on main: https://ci.example.com/run/1234
</channel>
```

Keep `meta` keys to letters, digits, and underscores, or they're dropped.